What does a full request with compaction turned on look like from Go? Sent to Claude Opus 5.6 on the Claude API, it names the beta `compact-2026-01-12`, places one compaction edit with no fields set under `ContextManagement`, and supplies `Model`, `MaxTokens` and `Messages` alongside them:

```go
params := anthropic.BetaMessageNewParams{
    Model:     "claude-opus-5-6",
    MaxTokens: 16000,
    Messages:  []anthropic.BetaMessageParam{ /* ... */ },
    Betas:     []anthropic.AnthropicBeta{"compact-2026-01-12"},
    ContextManagement: anthropic.BetaContextManagementConfigParam{
        Edits: []anthropic.BetaContextManagementConfigEditUnionParam{
            {OfCompact20260112: &anthropic.BetaCompact20260112EditParam{}},
        },
    },
}
resp, err := client.Beta.Messages.New(ctx, params)
if err != nil {
    log.Fatal(err)
}
```

In the Anthropic Go SDK, that edit type is `BetaCompact20260112EditParam`, selected through the union field `OfCompact20260112`.